**Q: Which tools help when I'm designing and testing a Zoom Team Chat bot?**

Three are named in `build-zoom-team-chat-app`, the Team Chat reference skill of the partner-built Zoom plugin in Anthropic's knowledge-work-plugins repository. The App Card Builder, at https://appssdk.zoom.us/cardbuilder/, is a visual card designer. ngrok (https://ngrok.com/) is for local webhook testing. Postman (https://www.postman.com/) is for API testing.

Of the three, ngrok also appears in the skill's getting-started checklist for the Chatbot API, the Zoom API that sends messages as a bot. There, setting up ngrok for local testing comes after configuring the Bot Endpoint URL and Slash Command and before implementing the webhook handler.